**Q: Code review checklist time. Before a hand-written Python loop runs a tool call that Claude streamed with `eager_input_streaming`, what has to be true?**

Three conditions, checked in this order. First, the finished message's `stop_reason` is `tool_use`. Second, `block.input` has the types your tool expects, because the Claude API does not validate input that streams eagerly (sent in fragments as it is generated). Third, any file path supplied by the model resolves inside your project root. The type check cannot replace the third condition, since a path that escapes the project is still a valid string.

```python
ROOT = Path.cwd().resolve()

def safe_to_run(response, block):
    if response.stop_reason != "tool_use":
        return False
    args = block.input
    if not (isinstance(args, dict) and isinstance(args.get("path"), str)
            and isinstance(args.get("contents"), str)):
        return False
    return (ROOT / args["path"]).resolve().is_relative_to(ROOT)
```

Here `response` is the result of `stream.get_final_message()`, and `block` is one of its `tool_use` blocks.